**When Claude calls tools more often than needed**

A developer who hands Claude a tool and leaves the decision to the model may see calls for questions that needed no tool. Over-eager tool calling is a tendency described in the Claude Cookbook's "Tool choice" notebook, which uses Claude Haiku 5.5. The recommended remedy is a detailed prompt that spells out which situations call for a tool and which do not. This advice applies to Claude API requests that leave tool selection to the model, the mode written as `tool_choice={"type": "auto"}`.